**Q: Sessions started failing this morning and I suspect our self-hosted Agent Proxy for Claude Code. I've never debugged it. Where do I begin?**

Start with the three health checks, run on the proxy's machine as the proxy's account:

* **Readiness**: `curl http://127.0.0.1:8081/readyz` answers 200 once Anthropic has accepted a heartbeat from the proxy.
* **`doctor`**: run `claude self-hosted-agent-proxy doctor`, using the full path of the proxy account's `claude`.
* **Traffic**: check the proxy's JSON-lines log for `agent_proxy_forward_complete` lines, which mark requests that the proxy read and finished forwarding.

These checks are the first step whether the proxy, a runner, or a session is what failed. Afterward, look up the text of the error you saw.